**I have three Python functions exposed as tools to Claude. How do I work out which one Claude wants and call it without a long if/elif chain?**

Use a dict that maps tool names to functions. In a traditional tool calling loop with the Anthropic Python SDK, iterate over `response.content` and keep the tool use blocks, which are Claude's requests to run a tool. Each has `name` (the tool), `input` (its arguments) and `id` (needed later to label the result).

```python
tool_functions = {
    "get_team_members": get_team_members,
    "get_expenses": get_expenses,
    "get_custom_budget": get_custom_budget,
}

for block in response.content:
    if isinstance(block, (BetaToolUseBlock, ToolUseBlock)):
        tool_name = block.name
        tool_input = block.input
        tool_use_id = block.id
        result = tool_functions[tool_name](**tool_input)
```

The `**` unpacks the input as keyword arguments. `ToolUseBlock` comes from `anthropic.types` and `BetaToolUseBlock` from `anthropic.types.beta`.